"How long do I have to reply, and how should the letter be organized?" A pharmacist has these two questions after his state board asks him for a written response.

According to its Claude marketplace listing, the BoardWise plugin lets Claude do four things for licensed professionals in this position. Claude can look up jurisdiction-specific response deadlines, generate structured outlines for response letters, search BoardWise's library of educational guides, and surface curated resources. The first two match the pharmacist's questions: with BoardWise added to Claude, he can ask for the deadline in his jurisdiction and for an outline of the letter. He can then ask for a relevant guide and further resources. One limit applies to everything that comes back. The listing states that all responses are general educational information and are not legal advice.